The summary paragraph of `narrative.md` spans the whole history of a `/claude-api hillclimb` run, the loop that tunes a Claude-powered app against a fixed eval. It accounts for every harness change made so far and its effect, not merely the newest one. Its inputs therefore come from every round directory `vN/`: all the `vN/change.md` files, which hold the rationale for each change, and all the `vN/summary.json` files, which hold each round's aggregate result. Reading only the latest pair is not enough to write it.